**Q: I gave a command in my Claude Code plugin both a `source` file and some `content` as a fallback, and now validation fails. Isn't a fallback allowed?**

It isn't. In the `commands` object map of `plugin.json`, every entry must set exactly one of the two. `source` is the path to the command's Markdown file, relative to the plugin root, and `content` is the command body written inline as Markdown. Validation rejects an entry that has both, and it also rejects an entry that has neither.

Different entries in one map can use different forms:

```json
{
  "commands": {
    "status": { "source": "./commands/status.md", "argumentHint": "[env]" },
    "about": { "content": "Explain what this plugin provides." }
  }
}
```

Here `status` comes from a file and `about` is inline. Remove one of the two keys from your entry.